The operations lead at a news-summarization service plans to flip all overnight traffic from Claude Opus 5.5 to Claude Opus 5.6 in one deploy. She has two questions: do the custom throughput ceilings arranged for the old model still apply, and is an all-at-once cutover safe?

On the Claude API, Claude Opus 5.6 shares its rate limits with Claude Opus 5.5, and that includes any custom limits. The service's existing ceilings therefore cover the new model too, as a shared allowance and not a second one.

The cutover plan needs changing, though. Claude Opus 5.6 has its own ramp limit, separate from the shared rate limits, so heavy traffic should move gradually. The developer can route a small share of requests to `claude-opus-5-6` and raise that share in steps until the migration is complete.